Compliance API access to Security posture is limited to reading. Security tools can read the changes that the claude.ai page records, the current results, and attestations (people's recorded statements about security controls). Creating an attestation is outside what the API does; someone who is allowed to attest makes it on the Security posture page in claude.ai. The page has a comparable limit toward configuration, since it reports on an organization's Claude settings and never changes them.